# Worked example: running several Custom Connectors in Claude

Dana leads two projects, a mobile app and a website redesign, and uses Claude in her browser. She wants Claude to work with her project management tool, her documentation system and her code repository. Each service has a remote MCP server, meaning a Model Context Protocol server hosted on the internet, and Claude reaches such a server through a Custom Connector.

**Connecting more than one server.** Claude supports connections to multiple remote MCP servers at the same time, so Dana does not have to disconnect one to use another. She opens Settings, clicks "Connectors", and repeats "Add" and then "Add custom connector" once for each server's URL.

**Keeping them clear.** The recommended practice with several connectors is to organize them by purpose or by project. Dana goes by project: the code repository server belongs to the mobile app, the documentation server belongs to the redesign, and the project management server supports both.

**Using them.** Once the servers are connected, their tools are available in Dana's conversations with Claude. She uses them to access external data from the documentation system, to automate routine tasks, and to integrate Claude with the workflow that her team already follows.

**Cleaning up.** When the redesign ships, Dana has no further use for the documentation server. Connectors should be reviewed regularly and the unused ones removed, so she removes it during her next look at the Connectors settings. Doing so keeps her workspace both organized and secure, and it leaves the two connectors that the mobile app project still depends on.